**Q: My tool names look like `lookup_project_status`. What's an easy way to show something friendlier while a call streams in from the Messages API?**

Keep a small dict that maps each tool's name to words for the user. In Python:

```python
STATUS = {"lookup_project_status": "Looking up project..."}
```

Pair it with a function, for example `on_status`, that shows a string as the status line, the single line of text displayed while the user waits. You write both `STATUS` and `on_status` yourself. When the `content_block_start` event that opens a `tool_use` block arrives, read the tool's name from it, look the name up in `STATUS`, and pass the result to `on_status`.